**How does an agent in Claude Managed Agents get at my data files? In TypeScript I used to list folders in `additionalDirectories`.**

You hand the files to the session instead of pointing at paths. In the Claude Agent SDK, `cwd` and `additionalDirectories` (`add_dirs` in Python) name directories on the machine where your process runs. Claude Managed Agents (beta) runs its built-in tools in a session sandbox against `/workspace`, so the replacement for those two options is to upload or mount files as session resources. For local files that the agent reads, upload them through the Files API and mount them as `resources` (`Resources` in the C# and Go SDKs). A folder of CSV reports that you once exposed by path, for instance, becomes a set of uploaded files mounted on the session.